**I heard Claude's browser toolset has 31 tools, but there's no way to run JavaScript or read console logs in mine. What's missing?**

The `browser_toolset_20260801` entry in the Messages API `tools` array declares 31 member tools, the individual actions such as `navigate` and `left_click`. Only 27 are available by default. The other four are disabled and appear only when you enable them: `javascript_exec`, `file_upload`, `read_console`, and `read_network`.

So the members you're looking for, `javascript_exec` and `read_console`, are both among the optional four. For security, leave `javascript_exec` and `file_upload` disabled unless you need them, because Claude acts on open-web content that may include text written to manipulate it.